**Q: When somebody shares a Claude Code Security scan project with our org, can I see whether colleagues got view-only rights or everything?**

The `access_level` field shows this. It appears on the `claude_code_security_scan_project_visibility_updated` activity in the Compliance API feed (`GET /v1/compliance/activities`) and gives the level granted to organization members, either `read_only` or `full`. The relevant fields of a share with read-only access look like this:

```json
{
  "type": "claude_code_security_scan_project_visibility_updated",
  "action": "shared",
  "access_level": "read_only"
}
```

`access_level` is an optional, nullable string that is only set when the project was shared. An `"unshared"` event, meaning the project was made private, carries no level. Don't confuse it with `access_via` on the same activity, which describes how the actor was authorized and not what members received.